**Q: I'm prepping for a change window. What information will Claude's Add key form want from me for an AWS key?**

Have a name and the key's ARN ready. The **Add key** dialog for customer-managed encryption keys (CMEK) follows the same order on Claude Platform and Claude Enterprise. The first screen asks for a **Display name** and the provider, where you select **AWS KMS**. After **Continue**, you paste the ARN into the **KMS key ARN** field and click **Add**.

Claude Enterprise also has you tick a checkbox confirming that you read the CMEK documentation before **Continue**. Treat **Add** as final on Claude Enterprise: the key can't be removed from the organization or replaced once added.